Arjun maintains a Java billing service whose Gradle build takes about six minutes. Watching a Claude Code cloud session, he sees Claude stop waiting on the build after two minutes, and he hunts through the environment settings for whatever rule caused it.

No cloud-specific rule is involved. An Anthropic-hosted cloud environment doesn't set its own command timeout, so the defaults of the Bash tool, which runs Claude's shell commands, apply. Claude waits 2 minutes for a foreground command by default and can ask for up to 10 minutes. A six-minute build is beyond the default but within what Claude can request. To raise those timeouts, Arjun can add `BASH_DEFAULT_TIMEOUT_MS` and `BASH_MAX_TIMEOUT_MS`, in milliseconds, to the environment's variables. Cloud sessions are included with Pro, Max, Ultra, and Team plans and Enterprise seats that include Claude Code.